Two tickets land on the board of a board-game rules helper whose model calls all go through Azure. One asks for a login button tied to Claude, and the other asks for profile records for users. The developer searches the Foundry portal for both.

Neither is part of Claude in Microsoft Foundry. Signing in with Claude is unsupported there, and so are the user profile endpoints at `/v1/user_profiles`. Picking Hosted on Anthropic instead of Hosted on Azure does not change this, because both are missing from Foundry as a whole.

Each has a route outside Foundry. For the login ticket, the developer creates the Signing in with Claude app in an organization on the first-party Claude API. For the second ticket, the developer creates the user profiles on the Claude API.